**Editor's corrections to a draft briefing on hosting Claude Managed Agents**

Four sentences in the draft need to change before it circulates.

**Draft:** "By default, customers supply the machines on which agent tools run."
**Correction:** The default is cloud sandboxes, where Anthropic hosts the sandboxes, the service and the model. Define the term for readers too: a sandbox is a container, VM or other isolated workspace where an agent's tools run commands and work on files.

**Draft:** "Self-hosted sandboxes and self-hosted Managed Agents are two names for one product."
**Correction:** The second extends the first, and each name states what you host. Self-hosted sandboxes give you the tool workspaces, while the service and the model stay with Anthropic. Self-hosted Managed Agents adds the service, which is the API, the agent loop and the storage for agents, sessions and session history. Only under this option can the model run either at Anthropic or at a provider that you choose.

**Draft:** "On our own server, a separate workspace and environment keeps each trust level apart."
**Correction:** That suggestion comes from the security model for self-hosted sandboxes, which proposes a workspace and an environment per trust boundary. Self-hosted Managed Agents departs from it and requires one deployment per trust level. A deployment is one or more servers, their database and your sandboxes.

**Draft:** "Everything that an agent writes runs in a sandbox unless we switch on extra features."
**Correction:** In self-hosted Managed Agents, dynamic workflows are already on by default. Agents write scripts for them, and the scripts execute within the server's own process, with no sandbox around them. Replace the sentence with an instruction to review how workflows run on the server.